Headers ending in `-reset` on a Claude API response give a point in time, written in RFC 3339 format, at which a rate limit is fully replenished. `anthropic-ratelimit-requests-reset` covers the request limit, while `anthropic-ratelimit-tokens-reset`, `anthropic-ratelimit-input-tokens-reset` and `anthropic-ratelimit-output-tokens-reset` cover the token, input token and output token limits. They differ in kind from `retry-after`, whose value is a count of seconds to wait before retrying and not a timestamp.